**Specific versus vague scenario labels**

"User needs help" is too vague to label a trigger scenario, and "Normal usage" fails because it is not specific. Labels such as "Pre-PR sanity check", "PR updated with new logic", "Proactive review of newly-written code" and "User-requested review after a feature lands" pass, since each is a short noun phrase naming a type of situation. This standard applies to the bold lead that starts each bullet under "When to invoke" in a Claude Code agent file, and it comes from `triggering-examples.md` in the agent-development skill of Anthropic's plugin-dev plugin.